**Our lab has paid for a regular Claude Team plan for a while now. Do we have to start a brand-new workspace to get the scientist discount?**

No. The Claude Team plan for scientists, which gives verified academic and nonprofit research groups discounted Team seats, can be applied to an existing Claude Team plan. Two conditions have to be met. The existing plan must be one that you manage, and you must be verified as eligible for the discounted plan before the pricing can be applied. Eligibility covers principal investigators or equivalent at accredited universities and nonprofit research institutes working in the natural sciences, mathematics, computer science, engineering, and related fields. Under the discount, Standard seats cost $0 and Premium seats cost $15 per user per month, for 12 months from sign-up.